**The `marketplace_id` parameter of Create Plugin**

`marketplace_id` is an optional form field of Create Plugin (`POST /v1/organizations/plugins`) in the Claude Plugins API, available to Claude Enterprise organizations. Its value, prefixed `marketplace_`, identifies the organization-owned plugin marketplace to create the Plugin in. That marketplace must be of the `manual` kind, meaning its Plugins are uploaded rather than synchronized from a repository. Without the field, the Plugin is created in the organization's library marketplace, an organization-owned `manual` marketplace that is created on first use.